Thinking blocks are the parts of a Claude API response that carry Claude's reasoning. When a thinking block from an earlier turn remains in the context of a later request, it is billed as input tokens. Its size for billing is the length of the full thinking, not the length of the summary. Whether earlier blocks are kept varies by model. Any block that the API strips or drops from the context costs nothing on that request.